Where do the HTTP headers of a failed Claude API call end up in Python? When the failure is an error response from the API, the Anthropic Python SDK attaches the raw `httpx2.Response`, with its headers, to the exception's `response` attribute and puts the status in `status_code`. The exception class to catch for this is `APIStatusError`.

```python
import anthropic

client = anthropic.Anthropic()

try:
    client.messages.create(
        max_tokens=1024,
        messages=[{"role": "user", "content": "Draft a short greeting."}],
        model="claude-opus-5-6",
    )
except anthropic.APIStatusError as error:
    raw = error.response  # httpx2.Response
    print("status:", error.status_code, raw)
```